Five overlapping files about one project, some of them out of date, show that saved notes have become cluttered. A developer can respond in the prompt with three points: keep the folder's content up-to-date, coherent and organized; feel free to rename or delete files that are no longer relevant; and "Do not create new files unless necessary." This note reinforces guidance that Claude already gets from the tool description of the Claude API memory tool (`memory_20250818`), so it is a remedy for observed clutter and not a setup step.